A developer who is building an AI-powered application on Claude faces a structural choice: fix the sequence of Claude calls in advance, or hand Claude some tools and let it decide what to do. The first option is called a workflow and the second is called an agent. These are the two main architectural patterns, and because their strengths and drawbacks differ, the scenario determines which one fits.